# How to Reach a Subagent After Restarting Claude Code

These steps apply to ordinary Claude Code subagents. A subagent that launched as an agent team teammate follows the separate agent team limitations.

**1. Resume the same session.** Subagent transcripts persist within the session that created them, so resuming that session after a restart lets you continue its subagents. The transcripts are separate files, which means an earlier compaction of the main conversation (the step that condenses its context) left them intact.

**2. Try the name first.** Ask Claude to message the subagent by name. A name that Claude assigned from the main conversation after its most recent compaction survives the restart. One assigned before that compaction does not. On versions before v2.1.299, every name was lost on restart, and Claude Code refused a send by name even when the agent ID still worked.

**3. If the name fails, look up the agent ID.** Each session keeps its subagent files in this directory:

```text
~/.claude/projects/{project}/{sessionId}/subagents/
```

Transcripts are named `agent-{agentId}.jsonl`. To match a name to an ID, search the `agent-{agentId}.meta.json` files for it, replacing the placeholders with your own values:

```bash
grep -l "code-reviewer" ~/.claude/projects/{project}/{sessionId}/subagents/agent-*.meta.json
```

The ID is part of the matching file name.

**4. Give Claude the ID.** Once one message has gone through by ID, the name works again. The exception is a name that a newer agent has taken in the meantime.

During a session you can also ask Claude directly for a subagent's agent ID whenever you want to refer to it explicitly.